**Google Ads and Meta Ads Skills by PaidSync.ai: an overview**

Google Ads and Meta Ads Skills by PaidSync.ai is a plugin in the Claude marketplace, listed at claude.com/marketplace/plugins/paidsync-ads-skills. It offers free ads skills that audit, fix and build across five products: Google Ads, Meta Ads, LinkedIn, GA4 (Google Analytics 4) and Tag Manager.

The listing describes the range of work in eleven topics. These are wasted spend, search terms and negatives, account audits, budget pacing, ad copy, conversion tracking, a full Search campaign build, call and offline conversions, cookie consent loss, location campaigns and agency weekly checks.

Each skill in the plugin handles a particular advertising job and has its own name. The included skills are:

- `ad-budget-pacing`
- `ad-copy-writer`
- `ad-waste-finder`
- `ads-drop-diagnosis`
- `ads-results-recap`
- `agency-weekly-check`

Alongside them the plugin includes one connector, shown in the listing as Paidsync, which connects to `mcp.paidsync.ai`.

There are two ways for the skills to get at advertising data. In the first, the user supplies exports, meaning reports taken out of the ad platforms, and the skills work from those. In the second, the skills work live through the bundled PaidSync connector. According to the listing, the skills ask for the user's approval before any change.